**CA revocation** on a Claude Enterprise MCP tunnel takes effect at once. As soon as a certificate authority (CA) is revoked, requests fail on every install that still uses it. The failures continue until one of two things happens: an Owner adds the CA again, or you replace the CA. This matters in the cleanup after a wrong tunnel domain or ID, where a CA may be revoked on the wrong tunnel.